A data engineer on Linux told Claude to kick off his nightly report early, and it started at once with no approval dialog. Days later he found that a scheduled run had paused its own task, again without asking him.

His company had updated Claude Desktop on 3P (third-party). In version 20.12914.0 or later, in Auto mode in the Claude tab on macOS and Linux, the safety classifier instead of a prompt decides two further things: whether Claude can start one of the user's scheduled tasks right away, and whether a scheduled run can pause its own task. Pausing is distinct from editing, since a scheduled run still asks before creating, changing or deleting a scheduled task. His organization's `"ask"` and `"blocked"` policies, set per tool in `toolPolicy` on managed MCP servers, continue to apply.